**Q: If I ask Claude Code to mock up a chart with invented numbers, could someone mistake the picture for real data?**

The bundled dataviz skill was updated to address that. In Claude Code 2.1.336, the skill was changed to mark charts drawn from made-up values as simulated, and the mark goes on the chart itself. A person looking at the chart therefore sees the label together with the figures. The same update to the dataviz skill, which ships bundled with Claude Code, changed one formatting detail as well: it keeps a bar's end label to one number.